**Inventory script needs every memory store in the workspace, archived ones too. Flag?**

Set `include_archived` to `true`. Without it, the Claude Managed Agents (beta) list call leaves archived memory stores out of the results. The spelling depends on the SDK: Java and PHP use `includeArchived`, while C# and Go use `IncludeArchived`. In Python, this loop covers both active and archived stores and prints three fields from each result:

```python
for memory_store in client.beta.memory_stores.list(include_archived=True):
    print(memory_store.id, memory_store.name, memory_store.archived_at)
```

An archived store is one that has been made read-only and can no longer be attached to new sessions.